"The Financial Services Guide to Building Autonomous AI Agents" is a guide published on claude.com. It sets out to demonstrate how to build secure, scalable AI agents with Claude, which it describes as Anthropic's family of state-of-the-art foundational models designed for safety and reliability. In the guide, Claude is deployed through Amazon Bedrock's fully managed generative AI infrastructure. Its intended readers work at financial institutions that want to move past AI experiments to production-scale deployments meeting their compliance, security and performance standards. The listed reading time is 33 minutes.